Setup of the Legal plugin's `/brief` skill in Claude Cowork begins with two actions. First, the user opens the Legal plugin and adds it, which brings `/brief` along. Second, the user connects the tools the skill draws on: the inbox, calendar, task tracker, chat, and whatever place holds reviews and decisions. `/brief` reads across all of these sources.